Three slow jobs run side by side in a legal research agent, and one finishes by naming the tools Claude should use next. Stripping those names out would clear the Messages API's 400 error ``a `tool_result` that holds a `tool_reference` block``, but the agent can't continue without them.

An async call's progress update or late result can't hold `tool_reference` blocks, and Claude doesn't receive blocks that are removed. When Claude might need them, that one call should become an ordinary call.

The developer ends the call, replaces its first result in `messages` with one final result holding only the `tool_reference` blocks, and removes its late results and any emptied `user` message. The other two calls can stay async, and the wait tool stays in `tools`. The edit invalidates the prompt cache from the first edited message on and can fail the prefix check if responses have thinking blocks.